Anthropic sends an email to the creator of a Claude Console API key as the key's expiration approaches. The warning has one exception, which depends on the key's lifetime: any key set to last less than 7 days expires with no warning email. A key created with the 3-hour or 1-day expiration preset falls under that exception.